Logging one line per finished run is a common need when a Claude Managed Agents (beta) agent starts dynamic workflow runs during a session. That line needs the run's identity and the way it ended, and a single event holds both: `workflow_run.status_ended`, with `workflow_run_id` for the first and `result.type` for the second. In the TypeScript SDK:

```typescript
for await (const event of stream) {
  if (event.type === "workflow_run.status_ended") {
    console.log(`Run ${event.workflow_run_id} ended: ${event.result.type}`);
  }
}
```

The session's work may continue afterwards, since the agent takes a turn on the run's ending notice and can start another run.